Mei leads a small team that plans to send AI-assisted improvements upstream to Model Context Protocol (MCP). She has been drafting her own checklist by guessing what reviewers might want.

She can take the list directly from the MCP AI Contribution Policy, which asks AI-assisted contributions to include five things:

1. **Clear disclosure of AI use:** the author is transparent about using AI and about the degree of use.
2. **Human understanding:** the author personally understands what the changes do.
3. **Clear rationale:** the author can explain why the change is needed and how it fits MCP's goals.
4. **Concrete evidence:** where applicable, test cases, scenarios or examples demonstrate the improvement.
5. **The author's own analysis:** the author says, in their own words, what they tested and what they are unsure about.

Mei has each teammate check a submission against these five points before opening it.